Two volunteers maintain a food bank's opening-hours page. One of them rewords the holiday notice by hand, and a minute later Claude tries to change the old wording at the other's request. The site's handler finds nothing to swap, leaves the file alone and sends back a blank success.

Here Claude is using the `str_replace` command of the text editor tool (`str_replace_based_edit_tool`), which names existing text in `old_str` and its replacement in `new_str`. The application performs the edit, so it also has to report the miss. When the old text occurs nowhere in the file, the reply should be a `tool_result` flagged with `"is_error": true` and an explanatory message:

```json
{
  "role": "user",
  "content": [
    {
      "type": "tool_result",
      "tool_use_id": "toolu_01A09q90qw90lq917835lq9",
      "content": "Error: No match found for replacement. Please check your text and try again.",
      "is_error": true
    }
  ]
}
```